Mei is a front-end developer who has Claude make dozens of small file changes from the chat panel in VS Code. She notices a short pause after each change and asks whether it has been shortened.

Claude Code 2.1.309 improved Edit and Write speed in the VS Code chat panel. After each edit there is a wait for new problems to appear. That wait is now 0.75 seconds in most cases, down from 1 to 1.5 seconds.

The figure comes with a qualifier: the changelog says "in most cases", so Mei should not expect 0.75 seconds on every single edit. Because the wait follows each edit, a session with many Edit and Write steps in the chat panel gets the shorter pause many times over.